Numbers and judgment are handled separately in the Claude for Manufacturing morning report. Claude decides the wording, which exceptions are significant, the reschedule move and the publish, but it must not recompute, retype or round a computed number. It builds the page from `pulse_model.json`, which contains everything the page shows, and quotes `figures.csv`, where each number has a row with its filter. A third file, `day_records.json`, carries one day record per covered day. All three come from `pulse_compute.py`, the engine bundled with `morning-plant-pulse`.